Depending on the task, agentic work can consume more tokens than a quick chat does. To manage that usage after Claude chat and Claude Cowork were merged into the unified Claude experience, admins on Claude Enterprise have a set of four controls. These are spend limits, pooled group budgets, model entitlements, and Efficient mode, which was new as of October 2026.